**Q: If Claude watches a shell script with Monitor, what counts as an event? And does running it in the background skip the permission checks I set up for Bash?**

It doesn't skip them. Whenever the `Monitor` tool in the Python Claude Agent SDK runs a command, the permission rules that govern the `Bash` tool apply to it in the same way.

As for events, the `command` input is a shell script, and every line the script writes to stdout reaches Claude as one event. The watch ends when the script exits. This input produces three events and then finishes:

```python
{
    "command": "for i in 1 2 3; do echo \"step $i\"; sleep 5; done",
    "description": "Report three steps",
}
```

When you use `command`, leave out `ws`, since `Monitor` takes exactly one source.